**The blocked model is still in the picker**

Mei, the sole administrator at a small architecture practice, wanted one model gone from Claude Desktop on third-party (3P). She copied the name she saw on screen, `Opus 5.5`, into the block list, yet her colleagues can still select it.

The list is `deniedModels`, supported in Claude Desktop 20.10192.0 or later. It understands family names such as `opus` and Claude model IDs. Any other text, such as a gateway routing alias (a name of its own that a gateway gives a model), turns off only the model with exactly that ID. `Opus 5.5` is the name that the picker shows and not an ID, so it turns off no Claude model. Mei replaces it with the versioned ID:

```json
{
  "deniedModels": ["claude-opus-5-5"]
}
```